**From a whole report to lists of numbers**

Before an application can retrieve the relevant part of a report for Claude, it divides the document into pieces of manageable size, for instance by making every report section its own piece. It then runs each piece through an embedding model, which returns numbers that represent the text. In a retrieval-augmented generation (RAG) pipeline, the dividing is called chunking and comes first, and the conversion to numbers is called generating embeddings and comes second.